The owner of a Claude Enterprise organization can cap how far members may go with each tool on a connector, a remote MCP server added for members. The cap is `blocked` when the tool cannot be used, `ask` when the member approves every call, and `allow` when Claude calls it without asking. The beta Claude Connectors API reports each cap as `max_permission` beside a `tool_name` in the `tool_policies` array. A leading `*` entry is the connector-wide default, named tools follow by `tool_name` with no repeats, and a tool lacking an entry has no restriction.